A progress display for an Outcomes run needs to know when the writer agent has stopped working and grading has begun. Outcomes, part of the Claude Managed Agents beta, gives a session a grader agent that evaluates the artifact against a rubric after each writer turn. That moment, whether it follows the first draft or a later revision, is signaled by the `span.outcome_evaluation_start` event. The Claude Cookbook's Python code uses it to report and reset a count of web searches and fetches.

```python
n_search = 0
with client.beta.sessions.events.stream(session.id, betas=["managed-agents-2026-04-01"]) as stream:
    for ev in stream:
        if ev.type == "agent.tool_use" and ev.name in ("web_search", "web_fetch"):
            n_search += 1
        elif ev.type == "span.outcome_evaluation_start":
            print(f"searched/fetched {n_search}×")
            n_search = 0
```